Six filters narrow down the biggest recent prediction market trades: market, category, side, size, wallet and date. They belong to the whale trade lookup in the Polywhaler plugin for Claude, where "whale" refers to large trades on Polymarket and Kalshi. Results carry Polywhaler's trade score for each buy made on Polymarket, a number that is an algorithmic estimate and not financial advice. How a trade turned out is included only after its market has resolved.